A few entries in a trade-show directory end mid-thought. They came from an overnight bulk job in which Claude searched the web for each exhibitor, and the importer published whatever text it received.

The job ran on the Message Batches API, the asynchronous interface for Messages requests. The importer should read `stop_reason` in each result's `message`. A value of `pause_turn` means that the server-side agentic loop returned before the turn was complete.

Such a turn can be continued. Submit the paused assistant content in a follow-up request, exactly as the `pause_turn` continuation pattern prescribes. The follow-up can be another batch request or a synchronous Messages API call, so an urgent entry can be finished right away.

There is one exception. If the request enabled Resumable Messages, which are in beta, continue it in a later batch and send its resumption token with the paused content.